Every edit to a Secret comes back denied on the cluster behind a logistics company's route-planning agent, because an admission policy blocks such changes. The agent runs on self-hosted Claude Managed Agents on GKE, and the team is on the last step of the move to the Agent Sandbox `v1beta1` API. That step updates owner references so that deleted sandboxes don't leave volumes and Secrets behind.

The team can run the loop without `secrets,` in its resource list, once for each environment's namespace:

```bash
for object in $(kubectl -n cma get pvc,pods,services -o jsonpath='{range .items[?(@.metadata.ownerReferences[0].apiVersion=="agents.x-k8s.io/v1alpha1")]}{.kind}/{.metadata.name} {end}'); do
  kubectl -n cma patch "$object" --type=json -p '[{"op":"replace","path":"/metadata/ownerReferences/0/apiVersion","value":"agents.x-k8s.io/v1beta1"}]'
done
```

Skipping Secrets creates a standing chore. Each time a sandbox that predates the move gets deleted, someone must delete the Secrets whose names begin with `<sandbox-name>-nonce`. If those Secrets remain, that sandbox's session can't get a new sandbox.